Staff at a consultancy have asked Noor for three conveniences in Claude Desktop on third-party (3P): using the Claude API without pasting in a key, bringing over data from their claude.ai accounts, and opening web pages inside the app. She keeps a list of everything that talks to Anthropic and wants to update it before approving.

Each request matches an optional feature, and each adds a connection to Anthropic once it is turned on:

- **Sign in with Claude Console** is used for the Claude API with no static key or credential helper.
- **Import from claude.ai** connects only while a user signs in to claude.ai and fetches an export in the import wizard.
- **The built-in browser** connects for its site safety check.

Noor adds an entry for each feature she enables and looks up the hosts that it needs. These connections are additional to the six that she can turn off.